Sort the entries in your authorization server's metadata into Claude's and the browser's. On a Claude Enterprise MCP tunnel with a route named `auth`, Claude's group moves to a hostname such as `https://auth.abc123.tunnel.anthropic.com`. That group covers the issuer, the token and registration endpoints, and a revocation or userinfo endpoint if the server has one. The sign-in URL in `authorization_endpoint` stays where members' browsers can load it, for instance `https://sso.example.corp/authorize`. Listing the two kinds of hostname in one document is called split metadata.